A product manager at a tutoring company is drafting requirements for an automated note-taker. Students should see it in the participant list of their Zoom lessons, and it should either capture the session itself or get Zoom to record it. Which part of the Zoom plugin for Claude applies?

The plugin's `meeting-sdk/linux` skill names three requirements it is meant for. The first is a visible bot that joins a real Zoom meeting. The second is a bot that records raw media on its own. The third is a bot that, once it has joined, triggers a cloud-recording workflow managed by Zoom. Her note-taker matches the first case and, depending on the recording choice, the second or third, so this skill on the Zoom Meeting SDK for Linux is where her engineers' work belongs.